**Four misconceptions about non-promptable offerings on Claude Platform**

Builders who want an offering built on Claude to count as non-promptable need limits that their product enforces. The beliefs below get those limits wrong.

**"A strict enough system prompt does the job."** A system prompt helps. It doesn't earn the classification by itself, however firmly it is worded, because the enforcement has to come from the product.

**"Custom instructions are fine if most people leave them off."** The builder of a non-promptable offering writes every instruction that Claude gets. Letting end customers add "custom instructions" breaks that guardrail, and making the feature optional doesn't change the result.

**"The safest request uses structured outputs and citations at once."** These are the two guardrails that limit output, and they suit different products. Structured outputs let a product return its own data instead of free text. Citations against the builder's own content fit a product that replies in sentences. The Claude API doesn't allow both in one request, so a single request can use only one of them.

**"The limit is in our web app, so we're covered."** A limit protects only the routes that apply it. Imagine a language school whose website confines Claude to placement questions while the school's API has no such limit. That offering might still be promptable. The school's engineers should search for any other way to reach Claude that skips the limit.